A freelance data consultant, Hannah, has been handed an access token by her client in place of a username and password. She wants to use it so that Claude Desktop can query the client's Denodo Virtual DataPort database.

The Denodo MCP Connector, a Claude marketplace extension that links Claude Desktop to a running Denodo MCP Server, has a mode for her case: the OAuth bearer token mode. In it, the user pastes a static JWT, which is the token that the connector presents to authenticate.

Automatic refresh is optional in this mode. Hannah can use the pasted JWT alone, or she can add automatic refresh, which works via a refresh token grant. The bearer token mode is one of three that the Denodo MCP Connector supports, alongside Basic Auth with username and password and the OAuth Authorization Code flow.